Fatima, a school district's curriculum coordinator, has Google Drive linked to her claude.ai account. When she wants a lesson outline from her Drive summarized for `#curriculum`, she asks Claude in a direct message, copies the answer and pastes it into the channel.

Claude Tag can spare her the round trip. Her Drive link is a personal connector, a tool added to her own account under **Customize > Connectors**. Personal connectors apply in her one-to-one DMs with Claude, which is why the DM works.

Claude can also use them in a channel, under two conditions: the task is her own, and she has allowed it. Fatima can make her request in `#curriculum` and allow Claude to use her personal connector there. The channel session also uses the admin-added Claude Tag connectors that apply to that channel.